The "paper checks" table is what the deploy-rollout triage reference in Anthropic's On-Call Kit calls its signature move. The responder lists everything that should make the system work and verifies each item. In the kit's fictional webhook incident the rows were: URL present in the config template, receiver endpoint up, service account listed in the receiver's auth config, and last template apply succeeded. All four passed, yet zero deliveries were observed. The instruction for that moment is to stop re-checking config and read what actually arrives.